**New to MCP extensions here. How does my client tell a server that it understands Events?**

Your client names the extension, `io.modelcontextprotocol/events` (MCP Events, currently Beta), in the per-request capabilities it sends. These go under `_meta` in the request's `params`, and the extension's value is an empty object:

```json
{
  "params": {
    "_meta": {
      "io.modelcontextprotocol/clientCapabilities": {
        "extensions": {
          "io.modelcontextprotocol/events": {}
        }
      }
    }
  }
}
```

The request's other fields sit alongside `_meta`. Declaring support on your side isn't enough to start calling methods. Check that the server advertised the extension in its `server/discover` capabilities, and don't send `events/*` requests to one that hasn't.